`1p` and `any` are two values of Claude Desktop's `deploymentMode` key, which the app reads since version 4.16336.0. With `1p`, the app always uses Claude.ai sign-in, even where the configuration names a third-party connection. It allows no Claude API account sign-in and no setup of the user's own. The value `any` is the same as leaving the key unset, so each person chooses at sign-in.